**Q: I assumed a beta Claude response in C# had a single generic "tool result" block. Which one do I pick?**

The union splits them up by tool. `BetaContentBlock`, the block type of a beta response in the Anthropic C# SDK, has 18 `TryPick*` variants, and seven are non-MCP tool results:

- `WebSearchToolResult`
- `WebFetchToolResult`
- `AdvisorToolResult`
- `CodeExecutionToolResult`
- `BashCodeExecutionToolResult`
- `TextEditorCodeExecutionToolResult`
- `ToolSearchToolResult`

MCP has three variants of its own: `McpToolUse`, `McpToolResult` and `McpToolListing`. Each name completes the `TryPick*` pattern, so you narrow a block with the method for the specific result you care about. Code execution spans three of the seven: the plain, Bash and text editor variants.